Priya, a backend developer, spent an afternoon running Claude Code in a separate copy of her repository and hand-edited a `.env` file there with test database settings. She quit the session and later found the file gone.

That separate copy was a git worktree, a working directory with its own files and branch. When you exit an interactive Claude Code session in a worktree that Claude created with git, Claude checks whether the worktree holds work. Three things count: changed or untracked files, uncommitted work inside checked-out submodules, and new commits. Gitignored files such as `.env` are not on that list, so they can be lost at exit. Priya's fix is a habit: before leaving the session, she copies any ignored file she still needs out of the worktree directory, which by default sits under `.claude/worktrees/<name>/` at the repository root.